Grace upgraded her Ruby integration to record a policy attestation on a user's profile, and she expected the beta interface to switch the feature on without extra work. She also needs a way to take an attestation back later.

The field she wants is `policy_attestations` on beta user profiles, added in Anthropic Ruby SDK 2.18.0 on 2026-12-07. In that release the beta user profiles resource stopped sending a beta value by default. Reading or writing `policy_attestations` required passing this beta value explicitly:

```
platform-efs-attestation-2026-11-05
```

Each value in `policy_attestations` is an object. To withdraw one, Grace sets its value to null.

The eligibility list methods (list, retrieve and download), which arrived in the same release, are the exception. They send that beta value themselves, so she does not need to pass it when calling them.